Level 2 in Anthropic's five-level Claude Cowork maturity model is the step of turning a task into a skill. A skill here is one markdown file that runs the same task the same way every time. To illustrate the level, Anthropic describes a `/variance-analysis` skill that knows the team's tables, its thresholds and the format that the CFO prefers.